A recruiter wants colleagues to click on the words "interview schedule" instead of seeing a long web address in her team post. She tries the square-bracket style she learned elsewhere, which is not the form Slack uses. According to the slack-messaging skill in the partner-built Slack plugin (anthropics/knowledge-work-plugins on GitHub), a link in mrkdwn, Slack's own markup syntax, is pipe-separated inside angle brackets:

```
<url|display text>
```

The address comes first, then a pipe character, then the words to display. For her post, that is `<url|interview schedule>` with the real address in place of `url`.

The Markdown form `[text](url)` appears in the skill's list of common mistakes to avoid. The order differs too: Markdown puts the text before the address, while mrkdwn puts the address before the text.